After sharing her Claude Code plugin with a colleague, an open-source maintainer realizes that its validation step points to a folder in her own home directory. That path means nothing on anyone else's machine.

The hook-development skill in Anthropic's plugin-dev toolkit gives a firm rule for this: always use `${CLAUDE_PLUGIN_ROOT}` in hook commands for portability. The variable is available in all command hooks, the kind that execute bash commands, and it holds the plugin directory. Building the script path from it removes the dependence on her personal folder layout. The skill's example looks like this:

```json
{
  "type": "command",
  "command": "bash ${CLAUDE_PLUGIN_ROOT}/scripts/validate.sh"
}
```

She replaces her absolute path with this form. The same pattern appears in the skill's SessionStart example, which runs `bash ${CLAUDE_PLUGIN_ROOT}/scripts/load-context.sh`.